**Stateless Messages API features outside HIPAA readiness**

A Claude feature can qualify for zero data retention (ZDR, Legacy or the beta Enterprise Frontier Safeguards) and still be ineligible for HIPAA readiness. Three cases on `/v1/messages` show this. Server-side compaction results that travel statelessly through the response come from threshold compaction, set with `context_management`. An in-memory, per-call search of tool definitions is the work of `tool_search`, which Anthropic runs. Output from an advisor model, returned in the response and not kept server-side, comes from the `advisor` tool. All three are marked "Yes" for ZDR and "No" for HIPAA.